"Is there a Korea or India option like the Japan one?" asks a developer at a webcomic publisher that translates speech bubbles with Claude from several Asia Pacific offices.

There is not. For the Messages API on Claude in Amazon Bedrock (`bedrock-mantle`), an inference profile routes across multiple regions within a geography, and Asia Pacific has two: JP and AU. Tokyo (`ap-northeast-1`) and Osaka (`ap-northeast-3`) offer Global and JP. Sydney (`ap-southeast-2`) and Melbourne (`ap-southeast-4`) offer Global and AU.

The other five regions offer Global only, meaning dynamic routing across all available regions: Seoul (`ap-northeast-2`), Mumbai (`ap-south-1`), Hyderabad (`ap-south-2`), Singapore (`ap-southeast-1`), and Jakarta (`ap-southeast-3`). The publisher's Seoul and Mumbai services use Global, and its Tokyo service can use Global or JP.